**Connectors Directory listing as a requirement for file transfers**

The Connectors Directory listing decides whether Claude transfers files with a connector. Claude does so only when a person added the connector from the directory and the address they connect to is an exact match for an address on the listing. Adding the MCP server by URL does not link the connector to the listing. With an unlinked connector, Claude sends no files and strips any files from the tools' results, and no error reaches the server. File transfers use an experimental MCP extension.